An identity administrator at a bank's IT subsidiary must decide how employees sign in to the model gateway from Claude's desktop app: in a browser window, or through the Microsoft sign-in built into the operating system.

Claude Desktop on 3P, the third-party deployment, makes this choice with `inferenceGatewayOidcAuthFlow` (Gateway sign-in flow, since version 1.25927.0), which sets how the identity provider (IdP) sign-in runs. The value `browser`, the default, uses the system browser. The value `broker` uses the OS Microsoft Entra broker and does not work on Linux.

The key is deprecated. Its replacement is `inferenceIdpAuthFlow` together with `inferenceIdpOidc`, to be adopted once every desktop in the fleet is on a release that reads them. If some of his machines are behind, he can stay on the original key, which will keep working with no end date set.